Who runs the shell command when Claude decides to total a column of numbers with a script? With the Claude API's code execution tool, the API does. Commands execute on the server, and Claude reads their output within that same request, so your program has nothing to run and no `tool_result` block to write for them. The exception is a turn in which Claude also calls a client tool that you defined. There the sandbox output is held until a later response, which comes after you have returned the `tool_result` blocks for your own tools.